A gym chain's membership analyst reports that long-standing members attend more often, and that this month's sign-ups trail last month's. A colleague points out that people who quit aren't in the data and that the month is only half over. He wonders what other traps he has missed.

The validate-data skill in Anthropic's Data Analyst plugin tells Claude to review an analysis systematically against a catalog of seven common analytical pitfalls: join explosion, survivorship bias, incomplete period comparison, denominator shifting, average of averages, timezone mismatches and selection bias. Join explosion is the case where a many-to-many join silently multiplies rows and inflates counts and sums.

His colleague's two objections correspond to survivorship bias and incomplete period comparison. Running `/validate-data` on the report covers the whole list in the third step of the skill's workflow.